**Anthropic trims long conversations before calling my endpoint, doesn't it?**

It does not: Inference hooks (Claude Enterprise only) send transcripts untruncated. The model's context window keeps bodies under about 10 MB in practice, but the protocol allows up to 64 MiB. Common defaults fall far short of that, with nginx `client_max_body_size` at 1 MB and Express `express.json()` at 100 kB. The mismatch is a security gap, because a body your AI security server rejects counts as a webhook failure. If failure handling is set to **Allow the request**, an oversized prompt would reach the model uninspected. Raise the limit at every layer in front of your handler.